The `breakdown-diagnosis` skill in Claude for Manufacturing instructs Claude that where a failure has a safety implication, it must be surfaced first, before any diagnosis. The skill calls this a done-when condition and its one non-negotiable ordering rule. The reason it gives is that a technician reading a ranked list of likely causes is already reaching for tools. A warning such as "this guard is defeated" or "that is a stored energy hazard" therefore has to arrive before whatever sends them toward the machine.